**Q: Our conversion numbers look off since last week. I only have Google Ads hooked up in HireOtto Marketing Skills, so I figure the conversion checking skill won't run until GA4 and Tag Manager are connected too?**

You don't need all three. The `conversion-tracking-validator` skill in HireOtto's Marketing Skills plugin for Claude works with any one of the GA4, Google Ads and GTM (Google Tag Manager) servers, or with any combination of them, so a Google Ads connection alone is enough. The skill validates the health of conversion measurement, compares activity and investigates regressions. It does this across whichever of those connections are both relevant and available.